**MCP resources**

Resources in the Model Context Protocol (MCP) are passive data sources that an MCP server offers for context. Access to them is read-only, and the application is the party that controls them. File contents, database schemas and API documentation are examples of the information a resource can provide. Retrieving documents, accessing knowledge bases and reading calendars are typical uses.